A practice administrator asks which contracts charge a late fee and suspects some were skipped because they call it a "carrying charge". She wonders whether a later checking step would catch the omission. According to the README of the contracts skill in Anthropic's Claude for Healthcare plugin, it would not: "paraphrase recall is capability". Paraphrase recall measures whether the extraction model finds facts written in disguised wording. Small models read past that vocabulary, and no downstream pass can recover what was never extracted. The README's measurements show the spread, with haiku at 72%, sonnet at 84%, fable at 98% and opus at 100%. Her remedy is to choose the strongest model she has for extraction, using the `--model` override on the sweep that reads the documents.